**Claude Code's context management strategies**

Claude Code employs more than one context management strategy in production. It uses compaction, which distills a context window into a high-fidelity summary, to handle long conversations. It also uses two complementary memory systems for cross-session persistence, memory being the strategy of writing notes to persistent external storage. The Claude Cookbook on context engineering (published March 20, 2026) cites Claude Code as a production user of these strategies.